**Q: The Claude API has explicit cache points with a TTL. Why didn't MCP's sampling-with-tools proposal just copy that?**

SEP-1577 (Sampling With Tools, created 2025-09-30) treated caching as out of scope and only floated that design as a follow-up option. For cache awareness in Model Context Protocol sampling, where a server requests a completion via `sampling/createMessage`, it mentioned explicit cache points and TTL (time to live) semantics as in the Claude API, including beta behavior for longer caching.

It weighed both sides. Explicit cache points would be easy to implement for at least one implementor, Anthropic. If they proved hard for others to implement, however, they would be unlikely to get approval. The SEP also floated implicit caching guidelines phrased as SHOULDs. Neither option was adopted by SEP-1577 itself.